A portfolio analyst is about to receive data on a prospective client who has a workplace retirement plan and a taxable account. Before building anything, she wants to know which details will have been pulled from the statements.

The prospect-intake skill in Anthropic's Claude for Financial Advisors plugin defines an extraction schema that each `statement-extract` subagent works to, and that Claude follows by hand if the subagent is unavailable. For every account it captures:

- account type or registration (401(k), IRA, brokerage, etc.), plus custodian or provider if shown
- holdings: ticker or fund name, shares or units, current value, and cost basis if present
- fees visible on the statement
- the statement or export date
- any restrictions noted, such as employer plan in-service withdrawal rules or vesting

For the workplace plan, she can expect any vesting terms or withdrawal rules noted on the statement to be recorded under restrictions.